A fantasy-football helper in Python fetches player stats through a tool, and league members want a line of commentary ahead of each lookup. The developer needs to know which SDK call turns that on.

Progress updates, the short notes that Claude writes between tool calls, have a display setting that is in beta. In the Anthropic Python SDK, the request therefore goes through the beta namespace, `client.beta.messages.create`, with two additions to the usual arguments: a `thinking` object whose `display` is `"updates"`, and a `betas` list.

```python
client = anthropic.Anthropic()

response = client.beta.messages.create(
    model="claude-opus-5-5",
    max_tokens=16000,
    thinking={"type": "adaptive", "display": "updates"},
    betas=["thinking-display-updates-2026-08-18"],
    tools=tools,
    messages=messages,
)
```

Here `tools` holds the stats tool's definition and `messages` holds the conversation. Updates arrive as thinking blocks with text, each right before its tool call, and the beta goes with every request.